**Test user for Linked billing**

The test user is the person who approves a Linked billing link on behalf of the test customer, the developer's second Claude organization used for trying the flow. Linked billing is a beta Claude API feature that bills requests to a customer's organization. The test user needs the Admin or Billing role in the test customer's organization. Their Claude email address also belongs on the app's **Test users** list, since only listed people can link an app that isn't live yet.